**OAuth Client Credentials extension for MCP: client support**

The OAuth Client Credentials extension for the Model Context Protocol (MCP), identified as `io.modelcontextprotocol/oauth-client-credentials`, lets automated systems connect to MCP servers with application-level credentials and no interactive user approval. Support for it differs from one MCP client to another. A developer should therefore not take it for granted that a chosen client implements the extension. The MCP client matrix lists the current implementation status across clients and is the place to confirm support before depending on this flow.